# Two ways to tell Claude where to sign in, compared

When an MCP server behind an MCP tunnel depends on an OAuth authorization server that Claude can't reach, Claude Enterprise offers two methods. Neither begins until the authorization server has a tunnel route, whose name plus the tunnel domain forms a tunnel hostname that only Claude can connect to.

| | **Tunnel OAuth configuration** | Split metadata |
| --- | --- | --- |
| Where the URLs live | In the connector, entered by an Owner | In two edited metadata documents |
| What is supplied | Issuer, Authorization endpoint, Token endpoint, optional Registration endpoint, Requested scopes | New hostnames in both documents |
| Issuer | The existing `https://` identifier, even an internal one such as `https://sso.example.corp:8443` | The route's tunnel hostname |
| Clients on your own network | The documents they read are unchanged | They receive tunnel hostnames and can't sign in |

**Where the methods agree.** The browser's sign-in address stays off the tunnel. The **Authorization endpoint** field refuses anything under `tunnel.anthropic.com` and takes the `https://` URL, public or corporate, with the host and port that members' browsers use. In split metadata, `authorization_endpoint` likewise needs a hostname that browsers can reach, as in `https://sso.example.corp/authorize`.

**Where they differ.** An internal value works in the **Issuer** field because Claude only validates with it and makes no connection to it. Split metadata moves `issuer` to the tunnel hostname along with the token and registration endpoints and any revocation or userinfo endpoint. That change reaches every other application that validates `issuer`, so check those first.

**A deciding question.** If a client on your network, such as Claude Code on a member's computer, reads either document to sign in, choose **Tunnel OAuth configuration**.